Enterprise Frontier Safeguards (EFS), which is in beta, can be turned on only by a company that Anthropic has approved. Approval normally comes through the standard EFS application. A company that was asked to apply by a software vendor takes a different route: it applies from the vendor's link and does not use the standard application process.